**`is_error` for out-of-bounds coordinates and actions that can't run**

`is_error` is the `tool_result` flag that your application sets to `true` when a call to Claude Platform's computer use toolset, `computer_toolset_20260801`, cannot be carried out. Besides failed screenshot capture, two cases use it: the call's coordinates fall outside the display bounds, or the action fails to run. In both, write a `content` message that says what went wrong, and keep `tool_use_id` and `"toolset_name": "computer"` on the block.

```json
{
  "type": "tool_result",
  "tool_use_id": "toolu_01Sb4g7TkY9wLu3pX6zM8eQc",
  "toolset_name": "computer",
  "content": "Error: The key press could not be run.",
  "is_error": true
}
```